The `type` field in a Zoom create-meeting request is a number that picks the kind of meeting. The rest-api skill of the Zoom plugin for Claude lists four values:

| Value | Type | Description |
|---|---|---|
| `1` | Instant | Start immediately, no fixed time |
| `2` | Scheduled | Fixed date/time |
| `3` | Recurring (no fixed time) | PMI meetings |
| `8` | Recurring (fixed time) | Series with schedule |

Two of the four are recurring types, and they differ in whether the time is fixed.